A single grammar pipeline in the Claude API backs two features. One is structured outputs, which returns validated JSON responses. The other takes the `input_schema` of a tool definition, turns it into a grammar, and holds Claude's tool arguments to that JSON Schema. This second feature is strict tool use, and a developer turns it on per tool by adding `strict: true` to the definition.